**Model switch mid-conversation: does it count as a prefix edit for preserved thinking?**

It does not. On Claude API models with preserved thinking (for example Claude Fable 5.2 or Claude Haiku 5.5), a `thinking` block's `signature` records both the conversation and the model that produced it. The prefix check compares the `system` prompt, the set of `tools` and the earlier messages against what you send. A separate model check decides whether the current model can read the block at all. A switch therefore leaves the compared prefix unchanged and needs no prefix fix, though whether the new model can use the earlier block is still up to the model check.